**Questions builders ask about system prompts and non-promptable status on Claude Platform**

Offerings built on the Claude API are classified as promptable or non-promptable, and each class has its own requirements. "End customers" below means the people who use your product.

*My system prompt tells Claude to discuss only recipes. Is the app non-promptable?*
Not on that basis. The prompt is useful, but the limits have to be enforced by the product. It must restrict what end customers are able to send, what they are able to see, or both.

*Can I offer a "custom instructions" box if it's switched off by default?*
No. In a non-promptable offering, you author every instruction. End customers can't be given a way to edit the system prompt, pick Claude's tools, or add custom instructions, and making the control optional doesn't change that.

*I use structured outputs. Does a schema count as a limit?*
That depends on the fields. Structured outputs have Claude answer according to a schema that you define. They limit output when Claude returns values that your code then looks up, for example recipe IDs that resolve to entries in your database, so the customer sees your data. A schema with an open text field leaves room for free text, and that field isn't a limit.

*My web app enforces all of this. Am I finished?*
Look for other routes to Claude first. Any path that skips the limit is a workaround. If the web app is restricted while your own API has no such restriction, the offering might still be promptable.